SSH sessions in Claude Desktop's Code tab, which run Claude Code on a remote machine that the user manages, are meant for machines that the user trusts. Anthropic gives the reason in its changelog: "Claude Code signs in and runs commands on the remote machine as you, so SSH sessions are meant for machines you trust." Both the sign-in and the commands happen as the user.